**Claude Code: finding where something happens**

Claude Code, Anthropic's coding agent, can locate a behavior that exists in a codebase but doesn't turn up by filename or simple text search. The developer describes the behavior in words:

```
> where do we validate email addresses in this codebase? I want to add a new rule
```

Claude Code searches the repository and opens candidate files. It returns file paths and line numbers with enough surrounding context to pick out the correct match. When several locations exist, it indicates which one is the source of truth.